A technical writer set up two folders of instructions for Claude Code and neither one appears. He called the first `anthropic-skills`, since it holds notes on Anthropic's API. He created the second by pasting a title from a web page, which brought along an invisible character.

Both names break Claude Code's rules for skills, the folders that hold a `SKILL.md` instruction file. Outside a plugin, a skill folder or command file doesn't load if its name is `anthropic-skills` or starts with `anthropic-skills:`, because those names are reserved for synced skills. Also outside a plugin, a skill folder doesn't load when its name contains a character such as a zero-width space or `<`. The fix is to rename both, typing the second name by hand:

```text
~/.claude/skills/api-notes/SKILL.md
~/.claude/skills/style-guide/SKILL.md
```